**We've got lots of end customers on the Claude API, and I'd love not to look each one up by hand. How do I see who Anthropic has restricted or banned?**

List your user profiles and filter on enforcement status. Sending both of these filters finds every profile that has an open enforcement action, meaning a restriction or a ban:

```
enforcement_status[]=restricted
enforcement_status[]=banned
```

When you care about just one customer, for example while handling a support ticket, retrieve that profile directly using the `uprof_` ID you stored at creation:

```
GET /v1/user_profiles/{id}
```

Either way, read `enforcement_status` and `enforcement_actions` on the returned profiles. For the list, continue requesting pages until `next_page` is `null`.